**Q: Claude Files API: are upload and list really the same URL?**

Yes. Both operations use the path `/v1/files`, and the HTTP method decides which one runs. A POST request to that path is the Upload File operation, and a GET request to it is the List Files operation:

```
POST /v1/files    # Upload File
GET  /v1/files    # List Files
```

Neither path contains a file identifier. That sets them apart from the remaining Files API operations (download, metadata and delete), which all include a `{file_id}` segment to pick out one particular file.